Some searches that Claude ran in chats were once missing from Claude Enterprise analytics, because certain search tools were not counted. A correction that went live on November 23, 2026 added them for data dated November 17, 2026 (UTC) or later and left older days as they were. Stored copies of the corrected days may no longer match, and Chat and Cowork unified accounts for most of the increase. The affected field is the top-level `web_search_count` of the List User Activity endpoint in the Claude Enterprise Analytics API.